**Expiry dates missing in the factory dashboard**

A machine-parts factory uploads inspection photos for Claude from a C# desktop station and a Go server. Neither program can show when a file will expire, because no such field comes back.

The `expires_at` field appears on Files API responses only when the request omits the old beta header `files-api-2025-04-14`. Both programs call `client.Beta.Files`, the beta namespace of Anthropic's C# and Go SDKs, on releases that add that header automatically. The beta namespace stopped sending it in C# 12.44.0 and Go 1.68.0.

There are two fixes. The team can call the stable namespace, spelled `client.Files` in both languages, or upgrade to those releases or later. After that, `expires_at` is always present and is `null` for files without an expiration. For a Files feature still in beta, both SDKs use `client.Beta.Files` with the feature's beta passed in `Betas`.